Claude Code 2.1.75 made two adjustments to how hooks are shown to the user. When a hook requires confirmation, the permission prompt displays the hook's source, which is settings, plugin, or skill. The release also suppressed async hook completion messages by default. Those messages stay visible in transcript mode or with this flag:

```
--verbose
```